# `inferenceCredentialKind` for Vertex AI: `interactive` replaces `oauth`

`inferenceCredentialKind` is the Claude Desktop configuration key that names the kind of credential used for inference. Claude Desktop v1.40609.0 (2026-08-27) let it accept `interactive` for Vertex AI, meaning Google sign-in, and deprecated the Vertex value `oauth`.

```
inferenceCredentialKind: "interactive"
```

`oauth` was accepted until October 7, 2026, 12:00 PM Pacific Time. After the cut-off it is reported as invalid, and the kind is derived from whichever credential fields are present.